`amount` is the cost figure on each result item from `GET /v1/organizations/cost_report`, the legacy Claude API cost endpoint. It is a decimal string expressed in the lowest currency units, such as cents. An `amount` of `"123.45"` in `"USD"` therefore stands for $1.23 and not $123.45. The neighboring `currency` field gives the currency code, which is currently always `"USD"`.

```json
{
  "amount": "123.45",
  "currency": "USD"
}
```